**An ignored domain claim at another company still counts**

Someone who let the deadline of a domain claim pass, even at an organization outside your parent organization, has both saved instruction values held back. A domain claim is a request to either bring personal account data into an organization or start fresh. The same outcome follows for a member who picked starting fresh, or who began moving personal data into any organization before September 1, 2026 (UTC); an unfinished move counts, as does one with no claim behind it. The Claude Compliance API user preferences endpoint (beta, Claude Enterprise only) calls these withheld instructions, covering `conversation_preferences` and `cowork_global_instructions`.